**Q: TARA, the road appraisal tool: big team, months of work? Any awards?**

Neither a big team nor months. According to the Code with Claude session description, one person built TARA, a transport engineer in Kampala who worked solo and finished it in 6 days as a hackathon entry. It did win an award: TARA took the hackathon's Keep Thinking Prize from a field of about 500 submissions. The winning entry is an AI tool, made with Claude Code, that takes dashcam footage and produces a complete economic appraisal of a road.